The Sheconomy campaign aims to get people who have never seen themselves as investors, women in particular, to reimagine what the world could look like if they used the economic power they already have. That description came in June 2026 from Bulbul Gupta, CEO and President of Pacific Community Ventures. Gupta said that in 2017 women owned 51% of U.S. assets for the first time, and that women control more and more with the $53 trillion wealth transfer from boomers to Gen X and millennials. She added that Sheconomy's founder, Janine, runs a national network called Invest for Better.